`prefix_diff.py` needs nothing from the response. Run over consecutive Claude Messages API requests, it reads only what your harness sent, which makes it the detector for preserved-thinking drops (thinking blocks lost because earlier history was edited) whatever shape the reply takes. Three response surfaces then confirm and explain its findings. From most to least reliable, they are the `input_transformations` array (beta header `thinking-binding-controls-2026-08-01`), the unpublished `anthropic-thinking-prefix-mismatch` header, and the 400 text returned when `prefix_mismatch_behavior` is `"error"`.